The churn-signals.md reference of the review-reputation skill, in Anthropic's Small Business plugin, explains how to interpret two Shopify order patterns. On repeat refunds it says: "Three refunds on the same SKU is a product problem, not three unhappy people," where a SKU identifies one product. On partial or split shipments, it notes that they generate "where is the rest of my order" contacts a week or two later.